A subscription invoice is the invoice Anthropic issues whenever a Claude Pro, Max, or Ultra plan purchased on the web renews. Its frequency follows the billing term: a monthly plan generates one every month, and an annual plan generates one once a year. Renewal is automatic, so the subscription continues and these invoices keep arriving until the subscriber cancels the plan.